`reloadPlugins(options?)`, `reloadSkills()` and `reloadOutputStyles()` are `Query` methods in the TypeScript Agent SDK that re-read files from disk into a running session. `reloadPlugins()` (v0.2.85 or later) resolves with the session's commands, subagents, plugins and MCP server status; its `holdOnCacheImpact` option requires v0.3.268 or later and `addPlugins` requires v0.3.301 or later. `reloadSkills()` (v0.3.163 or later) lists the skills available after the reload. `reloadOutputStyles()` (v0.3.261 or later) lists the available style names.

```typescript
reloadPlugins(options?: {
  holdOnCacheImpact?: boolean;
  addPlugins?: SdkPluginConfig[];
}): Promise<SDKControlReloadPluginsResponse>;
reloadSkills(): Promise<SDKControlReloadSkillsResponse>;
reloadOutputStyles(): Promise<SDKControlReloadOutputStylesResponse>;
```